The Claude Console and the Admin API are the two ways to add an AWS KMS key to Claude Platform and attach it to a workspace for customer-managed encryption keys (CMEK). The Console walks an administrator through the steps by hand, while the Admin API lets the same add-and-attach work run from a script. Attaching the key can't be undone: it can't later be removed from the workspace or replaced.